**Making the approval path routable when an owner is missing**

A proposed policy change needs an assigned owner for its approval path to be routable. If the `## Policy library` config names no owner for a policy, the draft still gets written, and the reviewer note at the top of the memo reports the missing owner and suggests assigning one with this command:

```
/regulatory-legal:cold-start-interview --redo
```

That fallback is what `/policy-redraft`, a skill of the regulatory-legal plugin in Anthropic's claude-for-legal GitHub repository, instructs Claude to follow.